**Design note: Claude Code and the Claude Console are separate billing systems**

Individual Claude Pro, Max, and Ultra subscribers who use Claude Code deal with two distinct systems. Claude Code, the coding tool, presents the option to continue through API credits. The Claude Console holds the optional auto-reload setting for managing those credits. The billing decisions stay with the user.

**The choice made in Claude Code.** A subscriber who accepts API credits is billed at standard API rates, separately from Pro, Max, or Ultra pricing. A subscriber who wants to stay strictly within the plan declines the option when it is presented and lets the usage period reset before continuing.

**The setting held in the Console.** Auto-reload adds credits automatically when the balance runs low. It is an independent Console feature, so it is checked and changed in the Console Billing settings and not through Claude Code. It applies only when the user has chosen to use API credits. Someone who wants to avoid automatic credit purchases adjusts it in the Console.

**Removing the choice altogether.** The API credit option can be kept from appearing. Run these commands in the terminal:

```
claude logout
claude login
```

During login, authenticate with only the Pro, Max, or Ultra credentials and add no Claude Console credentials. Claude Code will then draw on the plan allocation alone and won't prompt for API credits at a limit.

**Included credits are excluded.** The monthly API credits included with Max and Ultra plans can't be used in Claude Code or the Claude apps, including for usage credits (the option for continuing on a plan after reaching a limit).